Before writing code that pulls tag values out of Usage and Cost Analytics API rows, a developer needs to know how each project tag key is spelled in storage, since rows use that spelling (project tag reporting is in beta, header `analytics-usage-cost-2026-08-24`). Claude Platform can list the keys in their stored form. The credential for doing so is an Enterprise Admin API key carrying the scope `read:project_tags`.